Omar administers an Anthropic organization for a game studio with many similarly named projects. He has been adding prefixes such as "PURPLE-" to the names so that he can tell them apart at a glance in the Anthropic Console.

The Claude API's Create Workspace endpoint (`POST /v1/organizations/workspaces`) has an optional parameter for this: `display_color`, a hex color code that represents the Workspace in the Console. The value must match the pattern `^#[0-9A-Fa-f]{6}$` and be at most 7 characters, meaning a `#` followed by exactly six hexadecimal digits in upper or lower case.

```json
{
  "name": "Dialogue Generator",
  "display_color": "#6C5BB9"
}
```

A color name such as `purple`, a three-digit shorthand such as `#63B`, or a code without the leading `#` does not match the pattern.